`People.Read`, `Team.ReadBasic.All` and `Channel.ReadBasic.All` are non-default read permissions for the Claude Desktop Microsoft 365 connector in Claude for Government. `People.Read` lets Claude search for people by name or email address and, on Claude Desktop 19.9903.0 or later, see their contact details. `Team.ReadBasic.All` lists the member's teams in Microsoft Teams. `Channel.ReadBasic.All` lists the channels in the member's teams. Each is selected under **Access** on the **Microsoft 365** card and approved on the Entra app registration.